**Trace exercise: which of seven Files API calls leave an Activity Feed entry?**

The Activity Feed is the log kept by the Compliance API. For the Claude Files API it covers operations from the Claude Console, a CLI sign-in or a Developer API key, as long as the organization's Compliance API is on. In this trace a script uses a Developer API key, and the Compliance API is switched on between calls 2 and 3.

| # | Request | Compliance API | Entry |
| --- | --- | --- | --- |
| 1 | `POST /v1/files` | off | none |
| 2 | `DELETE /v1/files/{file_id}` | off | none |
| 3 | `POST /v1/files` | on | `platform_file_uploaded` |
| 4 | `GET /v1/files` (list) | on | none |
| 5 | `GET /v1/files/{file_id}` (metadata) | on | none |
| 6 | `GET /v1/files/{file_id}/content` on a generated file | on | `platform_file_content_downloaded` |
| 7 | `DELETE /v1/files/{file_id}` | on | `platform_file_deleted` |

Four rows are empty, for two separate reasons. Calls 1 and 2 are operations the feed would have recorded, but they happened while the Compliance API was off. Turning it on afterward does not bring those records back. Calls 4 and 5 are missing because listing files and reading metadata are never recorded, whatever the setting.

The same script on a cloud platform is audited through that provider's logs, which also need to be turned on. Claude Platform on AWS uses AWS CloudTrail data events. Claude Models on Google Cloud (Anthropic managed) uses Data Access logs in Cloud Audit Logs. The Google Cloud logs can miss actions taken in the Claude Console, and those are covered by turning on the Compliance API and reading its Activity Feed.